Amazon Bedrock API keys, the bearer tokens accepted by Claude in Amazon Bedrock on `bedrock-mantle`, exist in a short-term type and a long-term type. Where each can be generated:

- **Short-term:** the Amazon Bedrock console, or one of AWS's token generator libraries.
- **Long-term:** the Amazon Bedrock console.

The API keys page of the Amazon Bedrock User Guide has the instructions. Bearer tokens are the least preferred authentication path, intended for software that can't sign requests.